**I handle refusals myself by retrying on another model, without `fallbacks`. So async tool support is a non-issue for me?**

It still applies. A model that your application falls back to on the client side must support async tools too, the Claude Messages API feature for answering slow calls with `status: "running"` and sending results later.

Server-side fallback has its own rules for a request that has the wait tool, a running result or a late result:

- **An explicit `fallbacks` list:** every listed model must support async tools, or the request returns a 400 error.
- **`fallbacks: "default"`:** the API skips fallback models that lack support. If none is left for the refusal's category, the refusal stands.